Marcus, a platform administrator at an engineering consultancy, plans to pull down the packaged files of a few add-ons that colleagues keep in their own personal collections. Before he runs his script, he asks whether those downloads could show up in any record.

They could. The Claude API's organization endpoint for this is Download Plugin Version Archive, `GET /v1/organizations/plugins/{plugin_id}/versions/{version}/content`, which returns one Plugin version's `.zip` archive exactly as stored. When the Plugin comes from a member's personal plugin marketplace, the download can be recorded on the Compliance API activity feed. The statement covers Plugins from members' personal plugin marketplaces specifically, which is the kind Marcus intends to fetch, so he should expect that his downloads may appear on that feed.